Three credentials are on the table as the IT lead of a city bike-share company sets up a script to pull her engineers' Claude Code activity: a workspace key, a Console Admin API key, and an access token with the `org:admin` scope. She needs to know which ones the script can use.

The data comes from the Claude Code Analytics API on the Claude API, and its endpoints are part of the Admin API, so Admin API credentials are required. The Console Admin API key works, and so does the `org:admin` access token. The workspace key doesn't, and neither does any other key scoped to a single workspace. With the Admin API key, the request looks like this:

```bash cURL
curl "https://api.anthropic.com/v1/organizations/usage_report/claude_code?\
starting_at=2025-09-08" \
  -H "anthropic-version: 2026-10-21" \
  -H "x-api-key: $ANTHROPIC_ADMIN_KEY"
```